# Perspective AI: Customer Research by Conversation

Perspective AI appears in the Claude marketplace as a connector, meaning a link that lets Claude operate an outside service on a user's behalf. Its purpose is to find out why customers subscribe, stay or cancel. With it, Claude can design and field AI-moderated interviews with a company's customers and afterwards read the themes that emerge, along with the transcripts that support them.

The method differs from a survey. The listing describes a survey as collecting "whatever the question happened to ask." In Perspective AI, by the listing's account, an AI interviewer holds a real conversation with each participant. When someone gives a vague answer, the interviewer follows up. The research returns two kinds of output: the quotes themselves and the structured data behind them.

The intended users are teams at tech and subscription companies, specifically customer success, product, sales and marketing. The listing says these teams need to understand why customers subscribe, stay or cancel, and that they want the answer "in days rather than a quarter."

Three of the typical uses that the listing names show the conversational method at different points in a customer relationship. One is follow-up with NPS (Net Promoter Score) detractors and passives, the respondents who gave low or middling ratings, so that the score comes with an explanation. Another is concept and pricing tests run before a launch. A third is conversational intake, which qualifies leads through dialogue instead of collecting form fields.